"Can I unlock a tool just by naming it?" wonders the author of a library catalog chatbot on Claude Fable 5.1. After a patron enters a card number, her Python app plans to send this, although `place_hold` appears nowhere else in the request:

```python
{"role": "system", "content": [
    {"type": "tool_addition", "tool": {"type": "tool_reference", "name": "place_hold"}},
]}
```

In mid-conversation tool changes, a Claude API beta, a `tool_addition` by `tool_reference` works only for a tool already declared in `tools[]`. She should therefore list `place_hold` there from the first request, marked so that it starts hidden:

```python
{"name": "place_hold", "description": "Place a hold on a book",
 "input_schema": {"type": "object", "properties": {"title": {"type": "string"}}},
 "defer_loading": True}
```

A deferred tool is known to the request, yet it stays out of the model's context until the addition surfaces it. Additions by reference work under the beta header `inline-tools-2026-09-15` or `mid-conversation-tool-changes-2026-07-01`, the latter being the only choice on Bedrock Mantle and Vertex.